**Hook timeouts in Claude Code: cancellation and output**

A timeout on a command, HTTP or MCP tool hook causes Claude Code to cancel the hook and discard its output. One kind of hook is exempt: a command hook running in the background with `async: true`. On most events, the timed-out hook renders no decision. `PreModelSwitch`, the event that runs before a requested model switch, differs, because a hook canceled at its timeout there blocks the switch.